**Q: I've got the MCP Inspector running in Docker with port 6274 published, and now I want to try my tool's widget in the Apps tab. Is that one port enough?**

It isn't. MCP Apps are tools that carry a UI widget, and the Inspector serves that UI from a separate sandbox port. To use the **Apps** tab in Docker, publish the sandbox port `6275` as well:

```bash
docker run --rm -p 127.0.0.1:6274:6274 -p 127.0.0.1:6275:6275 \
  ghcr.io/modelcontextprotocol/inspector
```

If your app declares `_meta.ui.domain`, also publish `6278`, with `-p 127.0.0.1:6278:6278`.

Use the same number inside and outside the container for each of these ports, because the browser is handed the in-container port number. Every mapping also needs the `127.0.0.1:` prefix so that it stays on loopback.